Users and custom fields are two of the entities in the build plan for Canopy, a JIRA-like app specified in Anthropic's archived riv2025-long-horizon-coding-agent-demo repository. A user's `role` is admin, member or viewer. A custom field belongs to one project through a required `projectId`, and its `type` is text, number, date, select, multiselect or user. An `options` list of strings supplies the choices for select and multiselect fields.